**Checklist: gates to clear before grading a large Claude app eval**

This list is for an eval of a Claude-powered app whose inputs were pulled from production logs, number several hundred, and will guide repeated paid rounds of improvement (hill-climbing). Clear each gate before moving on to the grading method.

1. **Plan how the set gets reviewed.** An owner handed far more than a hundred cases will not go through them all, which empties the approval of meaning. Give the owner a stratified sample, drawn across the kinds of case in the set, and run programmatic checks over everything outside it.

2. **Check that the eval can see the win.** Estimate the noise floor, the amount a pass-rate can move by chance, and show it beside the smallest improvement the owner would act on. Decide the number of cases and the repetitions per case as one budget, now. Skipping this risks finding out, several paid rounds later, that the improvement was too small for this eval to register.

3. **Ask about the repository.** Since the cases originate in production, confirm during approval that the owner accepts this exact set living in the repo.

4. **Get an explicit yes.** Ask whether the inputs represent what the app actually receives, whether obvious cases are absent, and whether some do not matter. Do not continue until the owner has looked and agreed.

5. **Loop on reservations.** An answer like "mostly, but there are no non-English queries" is not yet approval. Address the objection and present the set once more.

The owner's trust in the final number comes from gates 4 and 5. An eval built without that sign-off still runs, but its score tends to be disregarded.